Two Google Cloud offerings of Claude have nearly identical names but different retention rules, and the words in parentheses tell them apart. "Google managed" means that the cloud provider processes the data, which is also the case on Amazon Bedrock. "Anthropic managed" means that Anthropic does. So before asking whether Anthropic's zero data retention (Legacy ZDR) or HIPAA readiness applies to a Bedrock or Google Cloud deployment, identify the data processor. Among these three platforms, Anthropic is the processor only on Claude Models on Google Cloud (Anthropic managed).